Keeping the hosted shopping agent of Anthropic's commerce-agents repository in sync with its code works differently for each part. Skill edits arrive with the next Managed Agents deploy because the manifest points at `../../skills/`. Tool descriptions on the MCP server are loaded from `shopping_agent.tools.registry` when the server starts. The custom tools in `agent.yaml` derive from that same registry, and `system.md` derives from `shopping_agent.prompt`. Those two files, plus the README's tool lists, are compared with their origins by `scripts/check.py`.